**`GATEWAY_TENANTS` and registry access on a real cluster**

`GATEWAY_TENANTS` is the static map of bearer tokens to tenants used by the gateway in the Claude Agent SDK Kubernetes hosting cookbook. It is only a stand-in for real credentials, so the cookbook says to put an identity provider (IdP) or API gateway, with TLS and auth, in front of the gateway before exposing it publicly. A real cluster also needs its nodes to have pull credentials for the image registry, through `imagePullSecrets`, IRSA/Workload Identity, or a public registry.